**Tracing three values from a Kubernetes pod to a Claude API federation rule**

Three strings tie a pod to its Workload Identity Federation (WIF) rule for the Claude API: the subject, the audience and the rule ID.

**The audience starts in the pod spec.** A `projected` volume holds a `serviceAccountToken` source, mounted read-only:

```yaml
volumes:
  - name: anthropic-token
    projected:
      sources:
        - serviceAccountToken:
            audience: https://api.anthropic.com
            expirationSeconds: 600
            path: token
```

Kubernetes writes a fresh JWT at the mount path and replaces it before `expirationSeconds` runs out. Audience and lifetime have to agree with what the rule expects.

**The subject comes from the service account.** The `sub` claim is built as `system:serviceaccount:<namespace>:<service-account>`. A pod running as `inference-worker` in namespace `inference` therefore carries `sub: "system:serviceaccount:inference:inference-worker"` and `aud: ["https://api.anthropic.com"]`.

**Both reappear in the rule's `match` block**, which maps matching tokens to an Anthropic service account:

```json
{
  "name": "onprem-inference",
  "issuer_id": "fdis_...",
  "match": {
    "subject_prefix": "system:serviceaccount:inference:inference-worker",
    "audience": "https://api.anthropic.com"
  },
  "target": {
    "type": "service_account",
    "service_account_id": "svac_..."
  },
  "workspace_id": "wrkspc_...",
  "oauth_scope": "workspace:developer",
  "token_lifetime_seconds": 3600
}
```

**The rule ID travels back to the pod.** The rule's `fdrl_...` ID goes into `ANTHROPIC_FEDERATION_RULE_ID`. Four other variables sit beside it. `ANTHROPIC_IDENTITY_TOKEN_FILE` points at the projected file, such as `/var/run/secrets/anthropic.com/token` when the volume is mounted at `/var/run/secrets/anthropic.com`. `ANTHROPIC_ORGANIZATION_ID` holds the organization's UUID, and `ANTHROPIC_SERVICE_ACCOUNT_ID` holds the `svac_...` ID. `ANTHROPIC_WORKSPACE_ID` takes a `wrkspc_...` ID and becomes mandatory when the rule covers multiple workspaces.